Professor Sarah Kummerfeld is Chief Scientific Officer of the Garvan Institute of Medical Research, an Australian biomedical research institute that has adopted Claude across its research and operations. In Anthropic's customer Q&A with Garvan, she said Claude was changing how the institute thinks about its work. By her account the change ran from the most basic tasks to large-scale analyses that people previously could not have done themselves. She added that staff who were already technical had become much more efficient and could think about problems at a higher level.